Every `#include` in a new hire's meeting-bot project is underlined in red, because the compiler has not been told where the header files live. For a Visual Studio project built on the Zoom Meeting SDK for Windows, the Zoom plugin's Windows skill (in Anthropic's knowledge-work-plugins repository) says which folders to add. He opens Project Properties → C/C++ → General → Additional Include Directories and enters three paths:

```
$(SolutionDir)SDK\$(PlatformTarget)\h
C:\vcpkg\packages\jsoncpp_x64-windows\include
C:\vcpkg\packages\curl_x64-windows\include
```

The first line points to the SDK's own headers, which the skill's project layout keeps in an `h` folder under `SDK\x64` and `SDK\x86`. The other two are the include folders of jsoncpp and curl, the dependencies that the quick start installs with vcpkg into `C:\vcpkg`.